**Q: I'm developing a Claude Code plugin that I also have installed from a marketplace. Do I have to uninstall the marketplace copy before testing my local one with `--plugin-dir`?**

Normally you don't. Claude Code 2.1.74 (March 12, 2026) changed `--plugin-dir` so that a local development copy overrides an installed marketplace plugin with the same name. You can leave the marketplace version installed and point the flag at your working directory.

There is one exception. If that plugin is force-enabled by managed settings, the local copy does not override it. So when your local edits don't seem to take effect on 2.1.74 or later, confirm that the two plugin names match and find out whether managed settings force-enable the plugin.